Data analyst Grace reports weekly on how many identity tokens her organization's agents received. Counting rows gives an inflated total, and the surplus changes from week to week.

The Compliance API defines how to count. Among `ccr_agent_proxy_anthropic_oidc_token_minted` events from `GET /v1/compliance/activities`, a mint through the Claude Tag mint broker appears both as the broker's report and as the Claude Code agent proxy's record. Issuances are counted from the broker's reports by distinct `report_id`. This bare UUID identifies the report itself and is present only on events whose `issuance_path` is `broker_report`. The broker creates it once per report and delivery retries repeat it, so several events with one `report_id` collapse to one issuance.

```python
issued = len({e["report_id"] for e in minted_events
              if e["issuance_path"] == "broker_report"})
```

Grace's Python total covers mints that went through the broker.